Forty form fields stand between a city-permit filing agent and a submitted application, all on one page. Its developer fears that describing the open pages after each keystroke would repeat the same lines forty times in Claude's context, so he starts building a cache of what was last sent.

That cache is unnecessary with the browser use tool (`browser_toolset_20260801`). The application returns its tab inventory in a `browser_state` block, and the Claude API turns the block into a Tab Context footer under the result's text. The API deduplicates this footer: if later results carry identical tab state, it isn't rendered again. Populating the block liberally therefore costs nothing.

He can attach the full `tabs` list to each successful result and let the API drop the repeats. The block's other rules still apply: at most one per `tool_result`, and none on a result with `is_error: true`.